**Finding an example request for a connectivity test**

A developer who has created an API key and wants to check their connection to the Claude API may be unsure what request to send. An example to follow already exists, and Anthropic provides it in the Getting started documentation. The developer can refer to that example, make the test request with their own valid key, and then confirm that it succeeded.